**I looked for `tool_runner` directly on `anthropic.messages` in Ruby. Where is it, and what do I pass it?**

It sits under the `beta` namespace: `anthropic.beta.messages.tool_runner`. The tool runner in the Anthropic Ruby SDK handles the tool execution loop. Subclass `Anthropic::BaseTool`, attach an input class with `input_schema`, implement `call`, and pass an instance in `tools`:

```ruby
anthropic = Anthropic::Client.new

class CalculatorInput < Anthropic::BaseModel
  required :lhs, Float
  required :rhs, Float
  required :operator, Anthropic::InputSchema::EnumOf[:+, :-]
end

class Calculator < Anthropic::BaseTool
  input_schema CalculatorInput

  def call(expr)
    case expr.operator
    when :+ then expr.lhs + expr.rhs
    when :- then expr.lhs - expr.rhs
    end
  end
end

anthropic.beta.messages.tool_runner(
  model: Anthropic::Model::CLAUDE_OPUS_5_6,
  max_tokens: 1024,
  messages: [{role: "user", content: "What's 42 - 17?"}],
  tools: [Calculator.new]
).each_message { |message| puts message.content }
```

Inside `call`, typed fields such as `expr.operator` are readable, and `each_message` iterates over the runner's messages.